**Putting the agent to work as the session is created**

When the task is known up front, the Claude Managed Agents beta (`managed-agents-2026-04-01`) can create the session, deliver the task and start the agent loop in one request. The opening list may contain user messages and outcome definitions, 50 events at most, and it passes or fails validation as a unit rather than event by event. The optional CreateSession array for this is `initial_events`.

```json
"initial_events": [
  {
    "type": "user.define_outcome",
    "description": "Build a sales forecast in .xlsx",
    "rubric": { "type": "text", "content": "Covers four quarters." }
  }
]
```

The other accepted type is `user.message`.